Claude Haiku 5.5 is the suggested model for a reading-heavy worker agent in a Claude Managed Agents (beta) multiagent roster, the list of agents a coordinator can delegate to. Such a worker searches, reads and extracts, then reports back. Claude Sonnet 5.6 is the alternative for a worker whose task needs more judgment. Both are smaller current-generation models, which leaves planning and synthesis to the large coordinator model.